Only SDK workers can collect final deliverables outside the working directory in self-hosted Claude Managed Agents (beta); an `ant` CLI worker needs a folder within it, like `/workspace/outputs` under `/workspace`. In both cases, the agent's system prompt should state the folder's full path, and the folder has to be writable by the worker's file tools. To make an outside folder writable for an SDK worker, list it in `allowed_roots` in Python, `allowedRoots` in TypeScript or `AllowedRoots` in Go.